# How to Learn the Zoom Video SDK for Web in Five Steps

The Zoom Video SDK for Web is a JavaScript library for building custom video sessions in the browser. The partner-built Zoom plugin for Claude, in the GitHub repository anthropics/knowledge-work-plugins, has a skill named `video-sdk/web` that recommends this study order for newcomers.

1. **Read the architecture pattern.** The skill reduces the SDK to one universal formula: Create Client → Init → Join → Get Stream → Use. It says that a developer who understands this formula can implement any feature.
2. **Implement session join.** The session join example contains complete working code for the JWT (a signature generated on the server) and for the join call.
3. **Listen to events.** The skill marks this step as critical, because the SDK is event-driven and an application must listen for events.
4. **Implement video.** The instruction here is "Use attachVideo(), NOT renderVideo()".
5. **Troubleshoot any issues.** The common issues guide offers a quick diagnostic checklist and error code tables.

The code below covers the last three stages of the formula and adds one event listener. It assumes that `client` has already been created and initialized.

```javascript
await client.join(topic, signature, userName, password); // Join
const stream = client.getMediaStream();                  // Get Stream
await stream.startVideo();                               // Use

client.on('chat-on-message', (payload) => {
  console.log(`${payload.sender.name}: ${payload.message}`);
});
```

Order matters within the formula. When `getMediaStream()` returns undefined, the skill's fix is to call it after `join()` completes.